**If I write a per-request cost function in Python for `claude-opus-5-5`, how much has to change when we move to another Claude model?**

Three constants change: the input, cache-read and output prices per million tokens. At Claude Opus 5.5 list prices, the calculation looks like this:

```python
INPUT_PER_MTOK = 4.00
CACHE_READ_PER_MTOK = 0.20  # 0.05x input here; differs by model
OUTPUT_PER_MTOK = 20.00

usage = response.usage
cache_writes = usage.cache_creation
writes_1h = cache_writes.ephemeral_1h_input_tokens if cache_writes else 0
writes_5m = cache_writes.ephemeral_5m_input_tokens if cache_writes else 0
cost = (
    usage.input_tokens * INPUT_PER_MTOK
    + writes_1h * INPUT_PER_MTOK * 2.0
    + writes_5m * INPUT_PER_MTOK * 1.25
    + (usage.cache_read_input_tokens or 0) * CACHE_READ_PER_MTOK
    + usage.output_tokens * OUTPUT_PER_MTOK
) / 1_000_000
```

`response` comes from `client.messages.create(...)`. The 2.0 and 1.25 factors are the 1-hour and 5-minute cache-write multipliers on the input price. On Claude Haiku 5.5 the rates depend on each request's prompt length, and fast mode rates apply when `usage.speed` is `"fast"`.